**Q: I read that Modern Web Guidance runs offline but still has telemetry you can switch off. True? And what's the setting?**

Both points match the plugin's listing in the Claude marketplace. According to that listing, Modern Web Guidance, which gives coding agents up-to-date web platform expertise, runs entirely offline with no external API calls. The listing also describes the plugin's telemetry as anonymous and says it can be disabled with this setting:

```
DISABLE_TELEMETRY=1
```

The name is `DISABLE_TELEMETRY` and the value that disables the telemetry is `1`.